An artifact entry in the Compliance API with no items in `versions` and a `null` `published_version_id` is normal when it represents a Claude Docs document. To pick these documents out, check for the `artifact_type` value `claude_docs`. A Claude Enterprise organization finds them in the results of the List code artifacts endpoint.